Samir leads a release team and is sketching a Claude Code mod. He wants a quick notice when a deploy finishes, a confirmation before risky commands, and a custom touch on the waiting indicator. Opening a full pane, the sidebar or framed region a mod can draw in, feels too heavy for each of these.

A mod has other places to draw. Besides a pane, it can draw in a band, and it can change rows Claude Code already draws, such as the spinner. A mod can also call Claude Code to show something for it: a toast, a status line, or a log line appears without starting a turn, and a question dialog holds a tool call until the user decides.

For Samir, a toast suits the deploy notice, the question dialog suits the confirmation, and the spinner row covers the waiting indicator.